`availableModelsMatch` and `deniedModels` are two managed settings for controlling models, both added in version 2.1.283 of Claude Code, Anthropic's agentic coding tool. Each works alongside the `availableModels` setting, whose entries allow models. When `availableModelsMatch` is set to `"exact"`, an `availableModels` entry allows only the model version it names, so new releases stay blocked until they are listed. `deniedModels` blocks specific models, and the block holds even when `availableModels` allows them.